**Commenter, Contributor and Editor access on Claude artifacts**

Commenter includes everything in Viewer access (opening the artifact and reading its comments), plus adding comments and downloading any files the artifact offers. Editor includes everything in Commenter and adds making changes. Contributor works differently: it lets people change the artifact's data but not the artifact itself. Contributor exists only on Claude Team and Enterprise plans, and only for artifacts that store shared data.